**Background session (Claude Code)**

A background session is a Claude Code session that keeps running without a terminal attached, so you can leave it and come back. Start one with this command:

```
claude --bg
```

To send the session you are currently in to the background, use this command:

```
/background
```